**Q: Our Claude Desktop Vertex setup uses Workforce Identity with the credential kind set to `interactive`. It has always been detected correctly, so can I leave it?**

Change it. Claude Desktop v1.40609.0 (2026-08-27) put an end date on that reading for third-party (3P) deployments. A Vertex configuration that sets `inferenceCredentialKind: "interactive"` together with `inferenceVertexWorkforceAudience`, and has no `inferenceVertexOAuthClientId`, was read as Workforce Identity only until October 7, 2026. After that date the same combination means Google sign-in. If Workforce Identity is what you intend, set the credential kind explicitly:

```json
{ "inferenceCredentialKind": "workforce" }
```